`thinking` and `effort` are Claude API request settings whose absence matters to cost. When a request omits both, the model's defaults apply. If the default for the model in use runs thinking, that thinking becomes a hidden output-token line item. A cost profile should therefore look up what the specific model does with both settings unset, since per-model defaults change across releases.